To provision users from PingFederate into Claude over SCIM, an organization must be on an Enterprise plan or be an eligible Console organization. The admin takes the SCIM endpoint shown in Claude's WorkOS setup flow and sets it as the target in PingFederate. The object configured with that target is an outbound provisioning channel.